**Q: I know the Pi Security plugin for Claude handles design reviews, findings, gatekeeper items, remediation plans and threat models. I think it also has something for playbooks and a knowledge base, though I can't remember the names. Have I got that right?**

You have. Outside those five groups, the plugin includes five more tools:

```
pi_knowledgebase_query
pi_playbook_comment_create
pi_playbook_task_query
pi_report_markdown_upload
whoami
```

The knowledge base tool is `pi_knowledgebase_query`, with `knowledgebase` written as one word. Playbooks have two tools, `pi_playbook_comment_create` and `pi_playbook_task_query`. Report upload is covered by `pi_report_markdown_upload`. The last one, `whoami`, is the only tool in the plugin whose name lacks the `pi_` prefix.